The `onboarding` skill in Claude for Manufacturing captures the structure of the plant's controlled documents, and the plugin's shared reply rules say a controlled document (a customer quote or NCR, for example) keeps that structure. Where the captured example is a `.docx` in the documents folder, the Word copy starts from that file. Otherwise the skill uses a plain layout and keeps the "template not on file" flag that the document already carries.